For work on pages, Claude can draw on four tools named `page_create`, `page_update`, `page_delete` and `page_describe`. For work on documents there are three more: `document_create`, `document_delete` and `document_outline`. Both groups, seven tools together, come from the Superhuman Docs plugin in the Claude marketplace, which connects Claude with Superhuman Docs.